**$5 already consumed: which new caps are accepted?**

Take a Claude Managed Agents (beta) session that was created with a $20 budget and has consumed exactly $5 of list cost. Amounts are in cents, so the current cap is "2000". Raising it to "3000" is valid, and so is cutting it to "600". Setting "500" is not accepted, because a replacement has to be strictly above what was consumed, and equality doesn't qualify. The field that carries the amount is `max_list_cost`; Java and PHP call it `maxListCost`, while C# and Go use `MaxListCost`.